**`endpoint.url_validation` and signature checks for Zoom webhooks**

`endpoint.url_validation` is something a Zoom webhook handler should handle, according to the Zoom plugin's REST API troubleshooting guide, `common-issues.md`. A webhook handler is the code that receives notifications sent by Zoom. The same line of the guide tells handlers to verify signatures. The Zoom plugin is a Claude plugin for planning, building and debugging Zoom integrations, located at `partner-built/zoom-plugin` in Anthropic's knowledge-work-plugins GitHub repository.